A broadcast developer wants to follow one guest's camera feed during a Zoom panel, confirm whose feed it is, and stop receiving it when the segment ends. Her app uses the Zoom Meeting SDK for Windows.

The `IZoomSDKRenderer` interface provides these operations, as listed in the Windows reference of the Zoom plugin in Anthropic's knowledge-work-plugins repository. `setRawDataResolution(ZoomSDKResolution)` sets the resolution. `subscribe(uint32_t userId, ZoomSDKRawDataType)` subscribes to video, taking the user's ID and a raw data type. `unSubscribe()`, spelled with a capital S, ends the subscription. These three methods all return `SDKError`.

Two getters report the renderer's settings. `getResolution()` returns a `ZoomSDKResolution`, and `getSubscribeId()` returns the user ID as a `uint32_t`, which answers her question of whose feed it is. Raw data access still requires host status, co-host status, recording permission from the host, or a recording token.